**Stopping repeated approvals for a workflow you run often**

Someone who runs the same Claude Code dynamic workflow (a subagent-orchestrating script) again and again in a project can stop the CLI from asking for approval on each launch. The consent covers only that workflow within that project, and it can be given only for workflows invoked by name: bundled ones, saved ones, and those from plugins. A script that Claude has just written for the task at hand doesn't qualify. When it does apply, the choice on the approval prompt is labeled **Yes, and don't ask again for `<name>` in `<path>`**, and picking it also launches the run.